Charges, plans, and subscriptions in Baremetrics SaaS analytics can each be read by Claude through a pair of tools, one named with `list_` and one with `get_`. The pairs are `list_charges` with `get_charge`, `list_plans` with `get_plan`, and `list_subscriptions` with `get_subscription`. None of the six writes data. They are part of the Baremetrics plugin listed in the Claude marketplace.